# Code review: a Claude Agent SDK repository summarizer in Python

The pull request describes this agent as "read-only, with no outside configuration":

```python
from claude_agent_sdk import ClaudeAgentOptions

options = ClaudeAgentOptions(
    model="claude-sonnet-5",
    allowed_tools=["Read", "Glob", "Grep"],
    max_turns=8,
    cwd="/path/to/repo",
)
```

**Comment 1: the tool list is not a restriction.** `allowed_tools` (`allowedTools` in TypeScript) pre-approves calls to the tools it names. Tools left off the list are still available to the agent, so these three names do not justify the "read-only" label. The SDK's allow and deny rules are the place to look next.

**Comment 2: outside configuration does load.** Because `setting_sources` (`settingSources` in TypeScript) is unset, the session reads the user, project and local settings files that the Claude Code CLI reads. This option selects the filesystem settings for the session, along with the CLAUDE.md files. An empty list skips all three sources:

```python
options = ClaudeAgentOptions(
    model="claude-sonnet-5",
    setting_sources=[],
)
```

**Comment 3: instructions have their own option.** The ticket asks for the agent to have instructions about how to write summaries. The agent's instructions are set with `system_prompt` in Python, or `systemPrompt` in TypeScript.

**Comment 4: the follow-up work maps to two more options.** The ticket also mentions adding a subagent and running our own code at points in the agent's lifecycle. Subagent definitions go in `agents`, and lifecycle callbacks go in `hooks`. Neither name changes between Python and TypeScript.